An IT administrator at a chain of physical therapy clinics wants Claude to look up tickets in the issue tracker from a single engineering channel in Slack. She plans to save the login first and narrow it down afterward.

Claude Tag, the Claude app that works in Slack channels, signs in to tools outside Slack from a channel only through Claude Tag connectors. Order matters here. The first credential she adds for a service from the **Claude's connectors** tab is on in every workspace and every channel as soon as she saves it, so the narrower reach has to be planned before the connector is added.

Claude Tag is not covered by Anthropic's Business Associate Agreement, so a healthcare organization like hers should add the connector inside a bundle and add that bundle only to the approved channels that need it.